**`return {...}` in a dynamic workflow script**

The `return` statement determines what a Claude Code dynamic workflow hands back. Whatever the JavaScript script returns is what arrives in the session that launched the workflow.

```javascript
return {...}
```

Intermediate results stay in script variables. In a fact-check workflow, every verdict and every quoted source line is held there, and only the final compiled report reaches the session, which keeps Claude's context clean.